Imagine asking a Claude Managed Agents session for a pull request and wanting it reworked until it meets your written criteria. Because a PR is one deliverable that can be checked, just like a report or an artifact, the session should begin with `user.define_outcome` rather than `user.message`. The harness then compares every iteration with your rubric while the agent keeps revising toward a pass. Do not pair it with a `user.message` in the kickoff: the choice is either one or the other.